Marguerite, a finance director, notices that company news reaches her in pieces. A Slack thread holds the quick reactions to a reorganization, an email chain holds the back-and-forth, and the written plan itself sits in Google Drive. A recap built from only one of them would tell part of the story.

Claude can draw on all three for a company digest, a publication-style summary of the week. Google Drive documents combined with Gmail and Slack discussions give Claude both formal and informal information, which makes for complete coverage. Marguerite enables the Slack connector and the Google Drive and Gmail integrations in Settings > Connectors before asking for the digest. If other company information that she wants included lives somewhere else, adding those sources gives Claude a more complete view.